# How to Set Up a First Task in Claude from Your Own Material

Suppose you want Claude, Anthropic's AI assistant, to summarize a quarter's project notes using only what your team wrote.

1. **Give Claude the material.** Attach the documents to your message. If there are many and you are on a paid plan, use the Claude desktop app and choose **Add folder** from the + menu. That hands Claude an entire folder on your computer, which it can read from and save into, so you don't upload files one by one.

2. **Connect apps that hold the rest.** Connectors, also in the + menu, let Claude read and act in apps you already use, such as email, calendar, drive, chat and CRM. You turn a connector on once. From then on every conversation can search that app and quote from it. Claude writes back only where you allow it.

3. **Check web search.** On Free, Pro, Max and Ultra plans it starts on. On Team and Enterprise plans it starts off until an admin enables it. This summary should come only from your documents, so turn it off. If your + menu has no web search toggle, put the instruction in the prompt.

4. **Write the request in plain language.** For example:

   > Summarize the decisions in these notes. Don't search the web. If anything in my request is unclear, ask me questions before you start.

5. **Steer the result.** A first prompt doesn't have to be perfect. If the summary is too long or stresses the wrong decisions, tell Claude, and it will adjust.